The deep-linking code sample in the partner-built Zoom plugin (Anthropic's knowledge-work-plugins repository) shows a Zoom App's backend fetching a link that opens the app in the Zoom client. It runs after the OAuth token exchange, posts to Zoom's API with the access token, reads `deeplink` from the JSON response and redirects the user. The link looks like `zoommtg://zoom.us/...` or similar.

```javascript
const response = await fetch('https://api.zoom.us/v2/zoomapp/deeplink', {
  method: 'POST',
  headers: {
    'Authorization': `Bearer ${accessToken}`,
    'Content-Type': 'application/json'
  },
  body: JSON.stringify({ action: '' })
});

const { deeplink } = await response.json();
res.redirect(deeplink);
```